**After the planning phase my agent shouldn't call `write_file` anymore. Filtering it out of `tools` now gives me 400s on Claude Fable 5.1. Why?**

Claude Fable 5.1 has preserved thinking: each `thinking` block's `signature` records the set of `tools` in force when it was produced. Deleting `write_file` changes that set, the replayed blocks stop matching, and where the Claude API enforces the check the default result is a 400 error.

Withdraw the tool with `tool_removal` instead, and leave the `write_file` entry in the `tools` array. That form is append-only, so what you already sent stays unchanged and the earlier reasoning remains valid. The opposite move has a matching form: when a tool becomes available mid-conversation, introduce it with `tool_addition`.